An IT administrator's company uses two Claude API workspaces, one for the finance team and one for marketing. Finance uploaded its valuation method for Claude last week, and a marketing developer now reports that he cannot find it from his side.

This is expected behavior. The upload is a custom skill, an expertise package that an organization creates for Claude, and custom skills uploaded through the Claude API are workspace-specific. The workspace is how access to them is controlled, so the administrator should choose the workspace for each upload according to who needs the skill.

To see what a workspace holds, the Claude Cookbook's Python notebook "Building Custom Skills for Claude" uses its own listing helper with an `Anthropic` client:

```python
all_skills = list_custom_skills(client)
print(f"Total custom skills in workspace: {len(all_skills)}")
```